**Retiring a federation rule completely or in one Claude workspace**

Retiring a federation rule can mean ending it everywhere or withdrawing it from one workspace, and the Anthropic Terraform provider has a different resource for each. A permanent archive of the rule comes from destroying `anthropic_federation_rule`, just as destroying `anthropic_federation_issuer` permanently archives an issuer. The narrower change, disabling the rule in a staging workspace for example, comes from destroying that workspace's `anthropic_federation_rule_workspace`. Check `applies_to_all_workspaces` beforehand: a value of `true` leaves the rule enabled there regardless.